**Void tool calls in a workflow run**

A void tool call, in Claude Managed Agents (beta), is one that was still waiting on your client when its dynamic workflow run finished with the calling thread or ended altogether. The server writes no result for such a call. If you send a tool result afterward, the server can refuse it with a 400. Late tool confirmations behave differently: one that comes too late returns 200, and that status doesn't mean the tool ran.